**The Agent Sandbox add-on was already enabled on our GKE cluster, and we have zero sandboxes. Can I skip straight to installing the latest self-hosted Claude Managed Agents release?**

Not quite. When the add-on was already on, check whether you need to migrate, and do so even if no sandboxes exist.

The order for a new install of the latest release starts with upgrading the cluster to 1.36.3-gke.1767000 or later, if you can. A cluster without the add-on then gets it with this command:

```bash
gcloud beta container clusters update <cluster> --enable-agent-sandbox
```

Should the cluster have to remain on an earlier GKE version, hold automatic upgrades. After you install, migrate your sandboxes before that hold ends.